**Nested skills and relative references**

A nested skill, an Agent Skill located inside another skill's directory, has its own root: the directory that contains its `SKILL.md`. SEP-2640 (MCP Skills Extension, created 2026-04-23, status Final) specifies that a relative reference in the nested skill's `SKILL.md` resolves against that nested root. How the file was reached makes no difference to the result, because each `SKILL.md` uses its own directory as the base.